In a Claude Code cloud session, a connector delivered to the session runs on the authorization that you gave in claude.ai. So when that connector, a remote Model Context Protocol (MCP) server, has to be authorized again, the fix happens on claude.ai too. Reconnect the connector there by opening claude.ai/customize/connectors.